Imagine that a reply from the Claude API includes a key named `my_field`, and the Go response struct declares nothing for it. The Anthropic Go SDK still lets you read the value as a raw JSON string. Look under the struct's `JSON` field for a map whose keys are strings and whose values are `respjson.Field`, then call `Raw()` on the matching entry. That map is `ExtraFields`, of type `map[string]respjson.Field`.

```go
// message comes from client.Messages.New()
value := message.JSON.ExtraFields["my_field"].Raw()
```